The Get Compliance Role endpoint of the Claude API has two path parameters, and both are strings. `org_uuid` holds the organization UUID, and `role_id` holds the role ID. They fill the placeholders in this route:

```
GET /v1/compliance/organizations/{org_uuid}/roles/{role_id}
```

The organization value comes first, after `organizations/`, and the role value comes last, after `roles/`.